An engineer at a real-estate listings site has begun writing his own Terraform module for a bucket, a key and permissions, guessing at what Anthropic needs to store Claude's safety data in Google Cloud.

The Claude Console already supplies that file. For customer-owned storage in Enterprise Frontier Safeguards (EFS, in beta), which keeps a workspace's Sealed Safety Data in a bucket in the customer's account, the download is `customer-bucket-setup-gcs.tf`. Applying it creates:

- the bucket
- an `HSM` Cloud KMS key that encrypts the bucket
- custom roles
- grants to Anthropic's accounts

It also prepares the bucket to hold Transcripts and Safety Cases. Since the file creates the bucket, he supplies a new bucket name. The key's protection level means that `constraints/cloudkms.allowedProtectionLevels` in his organization must allow `HSM`. The file comes from the Console whether he follows the Console route or the Admin API route.